**How ultrareview is billed**

Ultrareview is Claude Code's deep, multi-agent code review. It starts with `/code-review ultra` and runs as a cloud session on Anthropic's infrastructure. It is a research preview, so the feature, its pricing and its availability may change. As a premium feature, it draws on usage credits and not on the usage included with a plan.

The plan decides how a person starts out. Pro, Max and Ultra accounts each receive 3 free runs. The allotment is granted one time per account and never refreshes, and later reviews bill as usage credits. Team and Enterprise plans include no free runs, so every review is billed to the organization.

A paid review typically costs $5 to $25. The size of the change determines where it lands, and the launch dialog shows a matching estimate before the review begins.

The moment that matters for counting is the start of the cloud session. From that point the run counts, so a review that is stopped early or fails to complete still consumes a free run. Paid reviews are treated differently: only the portion that ran is billed.

Paid launches have two gates. First, the account or organization must have usage credits turned on, or Claude Code blocks the launch. People who can manage billing get a link to the billing settings, and the `/usage-credits` command checks or changes the setting. Second, Claude Code asks for confirmation of usage-credits billing once per conversation. Beginning a new conversation, with `/clear` for example, makes the confirmation appear again at the next paid review.